**Replacing a 90-day tunnel certificate in its last 30 days**

Server certificates issued by the setup component of a Docker Compose MCP tunnel in Claude Enterprise are valid for 90 days. Renewal happens once the remaining time is 30 days or less. A fresh install is far from that point, so a trial run there logs `server certificate not yet due for renewal; skipping`. The command that does this work is the `setup` service's `renew-cert`, called with `--renew-before=720h` and your own deployment path:

```bash
cd /path/to/mcp-tunnel && docker compose run --rm -T setup renew-cert --output=dir:/data --renew-before=720h
```